Underlord is Descript's AI editor. When a user directs the Descript plugin from Claude, for instance by asking for a podcast episode to be cleaned up, Underlord is the one that makes each edit. According to the plugin's listing in the Claude marketplace, those edits are made in a Descript project, which the user can then open and finish by hand.